**Q: I run a small concert series and I'm new to Claude plugins. Someone mentioned the Ticket Tailor plugin. Who is it for, and how much of the job does it cover?**

Event organisers are the intended users of the Ticket Tailor plugin for Claude. It supplies tools that interact with a Ticket Tailor box office account. On breadth, the plugin's listing in the Claude marketplace says that it "covers nearly every aspect of event ticketing: from event creation and ticket issuing, to managing orders, discounts, products, and more." That description is the listing's own claim, and its wording is "nearly every aspect", which stops short of promising that every ticketing task is covered.